Two kinds of existing agent have a migration path to managed infrastructure: those written with the Claude Agent SDK, and those implemented as a hand-written Messages API loop. Both end up on the same feature, which replaces self-written loop code and has not left beta. Its name is Claude Managed Agents, and the beta header that identifies it is `managed-agents-2026-04-01`.